`Getapicalllogs` and `getWebhookLogs` are the operation IDs of the two log endpoints in the Zoom Marketplace API, as listed in the Zoom plugin's reference in Anthropic's knowledge-work-plugins repository. The first gets an app's API call logs, and the second gets its webhook logs. Both are GET requests under the App tag, and `{appId}` in each path identifies the app.

```
GET /marketplace/apps/{appId}/api_call_logs
GET /marketplace/apps/{appId}/webhook_logs
```